A tester builds a bot that walks through a desktop photo editor's menus. He shrinks screenshots so they fit Claude's image limits, and now every click is offset in the same direction.

With the computer use toolset (`computer_toolset_20260801`), Claude gives coordinates in the pixel space of the full-display screenshots it was sent. His bot applies those numbers unchanged to a larger screen. He needs to keep the scale factor used for resizing and divide by it before clicking. In this Python sketch, `scale` is that factor and `perform_click` is his own function:

```python
def execute_click(x, y):
    screen_x = x / scale
    screen_y = y / scale
    perform_click(screen_x, screen_y)
```

The toolset accepts no display dimensions, so he has nothing to declare to the API. Resizing each screenshot on the way out and rescaling coordinates on the way back is the whole job.